Imagine a Claude API request whose `tool_result.content` holds three blocks. Under the rule introduced on May 1, 2025, cache control on the first or second block produced a validation error, while cache control on the third, being last, was moved to the parent block automatically for backward compatibility. Blocks in `document.source.content` were treated the same way. The required placement for cache control was the parent `content` block of `tool_result` and `document.source`.